A `match` arm that runs a tool or asks for approval inline holds up the whole stream loop of a Rust client for Claude Managed Agents (beta). Such a loop answers one call at a time. In the arm below, `approve` is your own approval function and `confirm` sends the decision, and the next `stream.try_next()` waits until both finish. No new events are read in the meantime.

```rust
Event::AgentToolUse(call) if call.evaluated_permission == Some(Permission::Ask) => {
    confirm(&call.id, approve(&call.name, &call.input)).await?;
}
```